Sometimes a rule in a higher Claude Approvals policy file should set aside whatever the policy files beneath it say about a changed file. One rule setting does that, and it also sets aside the `overwrite` rules that sit in the same policy file as the rule. It works only while the rule has a `verdict` and applies to the file: its paths match, it's enforced, and any `if` condition is true. The setting is written on the rule like this:

```yaml
    nested: bypass
```